The tax-season-organizer skill in Anthropic's Small Business plugin lists the quarterly estimated tax due dates for the 2025 tax year:

| Quarter | Period covered | Payment due |
|---|---|---|
| Q1 | Jan 1 – Mar 31 | April 15, 2025 |
| Q2 | Apr 1 – May 31 | June 16, 2025 |
| Q3 | Jun 1 – Aug 31 | September 15, 2025 |
| Q4 | Sep 1 – Dec 31 | January 15, 2026 |

The skill cautions that dates shift by a day or two each year around weekends and holidays, so the current year's dates should be confirmed and not carried forward from this table.